A comic-book archive's indexing job died, and the developer's dashboard filed it under "hit a size cap". She spent a morning shrinking batches before reading the reported type, which was `program_error`.

In Claude Managed Agents (beta), that value of `result.error.type` on a dynamic workflow run's `workflow_run.status_ended` event means the workflow failed, in one of three ways: its code failed; it let a failure on one of its threads, or in creating a thread, end the run; or it broke a rule for workflows that is not a limit.

Limits are reported under other types. A passed lifetime gives `timeout_error`, going over the run's thread limit gives `thread_limit_error`, and going over one of the server's further limits on a workflow gives `unknown_error`, a type that also covers the server being unable to continue and unrecoverable session termination. The dashboard should keep `program_error` out of its capacity bucket.